**Meeting minutes: do we need our own log verifier?**

*Topic.* Verifying our organization's Access Transparency transparency log on Claude Platform. The log is in beta, and its endpoints and response shapes can change during the beta.

**1. Goal.** Detect whether any Access Transparency event was removed or altered after the log committed it.

**2. Existing tool.** Priya presented `axt-verify`, Anthropic's open-source verifier at github.com/anthropics/axt-verify. It is one Go binary and would run on our own servers. The build host needs Go 1.27 or newer:

```bash
go install github.com/anthropics/axt-verify/cmd/axt-verify@latest
```

**3. What its `run` command does.** Tomas listed the sequence so that we could size a replacement:

- Fetch the latest checkpoint (the log's signed commitment to its entries) and verify the signature and origin line.
- Prove that the log is an append-only extension of the checkpoint saved last time.
- Page through Access Transparency events on the Compliance API's Activity Feed.
- Rebuild each event's leaves and verify an inclusion proof against them.
- Compare events verified earlier with the earlier record.
- Save the new checkpoint and progress to the `--state` file, where the next run begins.

**4. Building our own.** Mei asked what an in-house implementation would require. It should follow Anthropic's verification checklist for the log, step by step. It should also be built on a tlog-tiles library, since the log uses the C2SP tlog-tiles format, and the library has to support ECDSA note keys. Mei noted that ECDSA note key support is the first thing to confirm for any candidate library.

**5. Decision.** Deploy `axt-verify`. If a need for our own implementation arises, the work starts from the checklist and the library requirement in item 4.

*Actions.* Priya confirms the build host's Go version. Tomas chooses a durable path for the state file.